**`created_at` and `updated_at` in Compliance API project details**

`created_at` and `updated_at` are date-time strings in the Claude Compliance API's response to `GET /v1/compliance/apps/projects/{project_id}`. The first is the project's creation timestamp and the second is its last update timestamp. When `is_coordinated` is true (the project's conversations are remote sessions), `updated_at` moves only when the project's own record changes. A message in one of the project's sessions does not move it.

```json
{
  "created_at": "2025-03-12T18:22:41.123456Z",
  "updated_at": "2025-03-14T09:05:17.456789Z"
}
```